Two people can send different numbers of messages on the same Claude subscription, depending on how long their messages and attached files are, how long the ongoing conversation has grown, and which model or feature they pick. Those factors determine message capacity on the Claude Pro plan, which offers more usage per session than the Free plan but still has limits.